# Worked example: calling Claude Opus 5.5 on Google Cloud (Google managed)

A developer wants to send "Hello, world" to Claude Opus 5.5 (`claude-opus-5-5`) through the Google-managed option on Google Cloud, using curl. The request is built in three parts.

**The address.** The host is `aiplatform.googleapis.com`, and the path of the POST request carries five pieces of information: the project ID (`projects/$ANTHROPIC_VERTEX_PROJECT_ID`), the location (`locations/global`), the publisher (`publishers/anthropic`), the model (`models/claude-opus-5-5`) and the method (`:rawPredict`). Because the model ID sits in the URL just before `:rawPredict`, the JSON body contains no `model` field.

**The credentials.** The developer sends a bearer token in the `Authorization` header. The token comes from gcloud application-default credentials, and the shell substitution `$(gcloud auth application-default print-access-token)` fetches it when the command runs.

**The body.** The Claude API version is a JSON field here, written with an underscore: `"anthropic_version": "2026-10-21"`. It replaces the `anthropic-version` HTTP header, which this request does not send. The body also holds `max_tokens`, the cap on generated tokens, and `messages`, the conversation so far.

```bash
curl https://aiplatform.googleapis.com/v1/projects/$ANTHROPIC_VERTEX_PROJECT_ID/locations/global/publishers/anthropic/models/claude-opus-5-5:rawPredict \
    -H 'Content-Type: application/json' \
    -H "Authorization: Bearer $(gcloud auth application-default print-access-token)" \
    --max-time 600 \
    -d '{
          "anthropic_version": "2026-10-21",
          "max_tokens": 1024,
          "messages": [{"content": "Hello, world", "role": "user"}]
        }'
```

Only two headers appear in the command, `Content-Type` and `Authorization`, since the version and the model are carried by the body and the URL.